# How to give a group a pooled budget in Claude Enterprise

A pooled budget is a single monthly amount shared by all members of a group on Claude Enterprise. It differs from a group spend cap, which hands every member an identical individual limit. Pooling suits a team whose budget is fixed while some members use Claude far more than others.

## Check your permissions

Pools can be set by Owners, Primary Owners, the Billing role, and custom roles that have Billing (Can manage). That Billing permission is organization-wide. A person who can edit one group's pool can edit the pool of every group.

## If the group already has a spend limit

1. Go to Organization settings > Usage > Spend limits > By group/tier.
2. Open the group's menu.
3. Select "Edit limit."
4. Enter a Monthly pooled budget.
5. Add a Member monthly limit if you want one. This field is optional.

## If the group has no spend limit yet

1. Open the same By group/tier tab.
2. Click the add button.
3. Set the pooled budget while you add the group.

## Good to know

Pooled budgets aren't available through the Admin API yet, so use the settings steps above.

If what you want is the same allowance for each member, skip the pool. Ordinary group spend limits are also configured under Organization settings > Usage > By group/tier, and each one is set to a specific dollar amount or to "Unlimited."